The Claude for Healthcare plugin, from the GitHub repository anthropics/healthcare, is installed in two steps. The first command adds the repository as a plugin marketplace, and the second installs the plugin under the identifier `healthcare@healthcare`. The Quick Start in the repository's README gives them in this order:

```bash
/plugin marketplace add anthropics/healthcare
/plugin install healthcare@healthcare
```